After a colleague added an office label to a remote server's Claude Code settings, Marcus noticed the server's name had vanished from his telemetry events and metric datapoints. The `host.name` entry itself was untouched, so he suspected the collector.

A likelier cause is a space. If any value in `OTEL_RESOURCE_ATTRIBUTES` has a space inside it, Claude Code can leave `host.name` off events and datapoints. To find the culprit, Marcus opens a terminal session of Claude Code on the remote machine and runs `/status`, which shows which value has the space.

He then takes the space out of that value. Whitespace isn't an allowed character in this variable, so a space that must be kept is written as `%20`, as in `org.name=Example%20Organization`.